"Try again" is the button that a car-repair walkthrough app shows after any failure. One mechanic has pressed it a dozen times, even after the developer fixed a bug that reworded earlier messages. The Claude API still returns a 400 `invalid_request_error` saying "The block is bound to a different conversation."

A thinking block (earlier model reasoning sent back in the history) failed the prefix check on the content before it. Resending the same history fails the same way, and the code fix doesn't help while the edit remains in this conversation's history. The request itself has to change, in one of two ways:

* Send the `thinking-binding-controls-2026-08-01` beta header and set `thinking.block_binding.prefix_mismatch_behavior` to `"drop_block"`, on the retry and every later request. On Claude Sonnet 5.5 and Claude Haiku 5.5, this works only with `thinking: {"type": "adaptive"}`.
* Strip the named block and every later `thinking` and `redacted_thinking` block, and keep them out of later requests.